**Q: Can I count Claude API OpenTelemetry spans to get an exact number of model requests? I assume each span arrives exactly once.**

That assumption doesn't hold in either direction. The Claude API sends spans to a destination (your observability platform's OTLP endpoint) under two rules:

- **At least once.** The same span can reach your destination more than once, which inflates a raw count. Remove duplicates by the combination of trace ID and span ID.
- **Best effort.** A span can be lost before delivery, and the API can't send a lost span again.

Deduplicating on trace ID and span ID fixes the overcount. Nothing on your side recovers a lost span, so the deduplicated count can still fall short of the true number of requests.